# What `/ship` checks before it commits

`/ship` is a Claude Code command that opens a pull request or merge request. Before committing, it looks at the repository and at the name of each changed file. In some cases it leaves the commit or the push to you and says why. Such a message can start with `Nothing committed or pushed`, `Nothing pushed`, `I didn't push anything`, `There is no pull request to watch`, or `This branch has no open pull request`.

**Public repositories.** The text is `For a public repository /ship doesn't commit anything for you` or `from this window /ship doesn't push to a public one`. Make the commit yourself on a branch other than the default branch. In VS Code or the Desktop app, switch to a terminal session.

**Names that suggest secrets.** A changed `.env` or `password.txt` produces `By its name, this file may hold secrets` or `By their names, these files may hold secrets`. If the file holds no secret, commit on a non-default branch yourself. Otherwise set it aside, for example with `git stash push -u -- <file>`.

**Configuration files.** A file that configures git, CI, or a coding agent, such as `.gitignore`, produces `Your work changes files that can run code or set rules elsewhere`. You commit that work yourself, away from the default branch.

**Empty files that you didn't create.** On Linux and WSL2, the Claude Code sandbox keeps empty files such as `.bashrc` or `.gitconfig` in your checkout while a sandboxed command runs. Don't stash, commit, or delete them before the command ends. Stop it, for example from `/tasks`, or wait, and the sandbox removes them. Remove leftovers yourself only if they stay after every sandboxed command has ended.

After the step for your case, run `/ship` again with the same arguments.